**Q: I need a model for a high-traffic feature where response time matters. What's the current Haiku, what are its limits, and where can I run it?**

That's Claude Haiku 5.5, model ID `claude-haiku-5-5`, released October 7, 2026. Anthropic describes it as its most capable model tuned for high-volume and latency-sensitive work. The context window is 1M tokens, and output tops out at 128k tokens. It supports adaptive thinking along with the effort parameter.

Five platforms offer it:

- Claude API
- Claude in Amazon Bedrock
- Claude Platform on AWS
- Claude Models on Google Cloud (Google managed)
- Claude in Microsoft Foundry

If you have code written for Claude Haiku 4.5, test it before switching, because some of it can break on Claude Haiku 5.5.